**Why secrets may sit unencrypted in `~/.mcp-inspector/secrets.json`**

In a headless or SSH session, on Termux, in a container with a mounted volume, or on Linux lacking libsecret or a Secret Service, there is no OS keychain to hold credentials. A developer testing Model Context Protocol (MCP) servers there should expect OAuth tokens, OAuth client secrets and stdio `env:` values to be saved in `~/.mcp-inspector/secrets.json` without encryption, unless they provide a key. Holding the secrets only in memory is another option. This file is the MCP Inspector's fallback, and wherever a keychain is available the Inspector uses the keychain.